**The 200 response of Delete a Memory Store (Amazon Bedrock)**

Delete a Memory Store, the Claude API's beta endpoint on Amazon Bedrock for permanently removing a memory store, replies to a successful call with status 200 and a JSON object. The object has the fields `id`, `memory_store_id` and `type`, and `type` is set to `"memory_store_deleted"`. In this example the first two values are placeholders:

```json
{
  "id": "id",
  "memory_store_id": "memory_store_id",
  "type": "memory_store_deleted"
}
```